"Review that follows through" is the code review capability of Cosmos by Harness, a software factory platform powered by Claude. The product's listing in the Claude Marketplace says that every pull request gets a substantive first-pass review. The capability also covers what comes afterward: when a reviewer leaves a comment or a check fails, an agent makes the fix on the same pull request.